A developer running a documentation-site builder wants to update the GitHub token on a repository that his agent is already using. He passes the repository's URL as the identifier, since that is the only name he kept.

In Claude Managed Agents (beta), updates address a session resource by its own identifier. A mounted repository is a resource, and every resource has an `id` field (`ID` in the C# and Go SDKs) whose value looks like `sesrsc_01ABC...`.

There are two ways to get it. The `id` is returned at session creation time, so he can store it then. If he didn't, listing the session's resources returns it:

```
GET /v1/sessions/{session_id}/resources
```

In Python the equivalent call is `client.beta.sessions.resources.list(session.id)`, and `listed.data[0].id` reads the first resource's ID when the result is stored in `listed`. That value is what he supplies to the update call.